# Code review: repository configuration for Claude Code cloud sessions

A pull request adds a subagent under `.claude/agents/` and this `.claude/settings.json`. The author wants Claude to stop showing plugin suggestion cards in cloud sessions, the Claude Code sessions that run on cloud infrastructure.

```json
{
  "permissions": {
    "deny": ["SuggestPluginInstall"]
  }
}
```

**Comment 1: list both tools.** Turning off suggestions means denying `SearchPlugins` as well:

```json
{
  "permissions": {
    "deny": ["SearchPlugins", "SuggestPluginInstall"]
  }
}
```

**Comment 2: confirm the file is honored.** Committing these rules works in a session that reads the repository's `.claude/settings.json`. If the managed settings that apply to the session set `allowManagedPermissionRulesOnly`, Claude Code ignores every permission rule in this file, deny rules included, and the rules belong in those managed settings.

**Comment 3: the cards don't block work.** The description says the cards stall tasks. A card listing plugins with an **Add** button is a suggestion Claude can make unprompted. Nobody has to answer it, and Claude continues the task regardless.

**Comment 4: the subagent location is right.** Files in `.claude/agents/` load automatically, and Claude can spawn subagents through the Agent tool to run research or parallel work in their own context window. For projects, loading varies by thread, so verify it there.

**Comment 5: where other settings go.** The author asked about `/config`. In the browser at claude.ai/code it opens **Settings > Code**. A cloud session's setting is changed through an environment variable on the cloud environment, or by committing the key to this file when the session reads it. For earlier compaction on any model, set `CLAUDE_CODE_AUTO_COMPACT_WINDOW` to a smaller window such as `150000` in the environment's variables.